Commands and file edits in Anthropic's terminal-agent test of August 27 to 28, 2026 did not pass through the platform's built-in tools. The agent called a custom shell and a custom file editor instead, and the evaluation harness executed that pair in a container belonging to the task at hand. Apart from this substitution, the configuration matched the defaults that external accounts receive. Two runs per model at `high` effort completed the setup, which was Anthropic's Terminal-Bench 3 evaluation on Claude Managed Agents.